Dan, a junior developer, is asked to pull the company's organization-wide Anthropic notification endpoint into a Terraform module. He knows its label and its web address and is unsure which details he has to supply.

The `anthropic_beta_organization_webhook` data source in the Anthropic Terraform provider (public beta) reads a webhook endpoint, an HTTPS URL owned by the organization that receives a signed request for each subscribed event. It has exactly one required argument: `webhook_endpoint_id`, a String holding the ID of the webhook endpoint. The label (`name`) and the address (`url`) are read-only attributes, so Dan cannot use them as inputs. He needs the endpoint's ID:

```hcl
variable "endpoint_id" {
  type = string
}

data "anthropic_beta_organization_webhook" "notifications" {
  webhook_endpoint_id = var.endpoint_id
}
```